### Which MCP servers get three more tries at startup

Three extra attempts at most is what Claude Code gives a Model Context Protocol (MCP) server whose initial connection hits a temporary problem like a timeout, a refused connection, or a 5xx response. After those are used up, the server's status becomes failed. Only HTTP and SSE servers receive this treatment; stdio and WebSocket servers are excluded. When a WebSocket server fails its initial connection and you are in an interactive terminal session, open `/mcp`, go to that server's menu, and choose **Reconnect**.